Tasks created in the unified Claude experience count as covered when they are Cowork scheduled tasks. The Compliance API's remote session list, available to Claude Enterprise organizations, returns their cloud runs just as it returns the cloud runs of any other Cowork scheduled task. The usual limit also applies: when the user deletes the task, its run sessions are deleted and cannot be recovered through the Compliance API.